**I heard that AI agents cut a bank's credit turnaround time by 60 percent, per Anthropic's agents guide. Do I have that right?**

The 60 belongs to a different figure. Anthropic's guide "Building Effective AI Agents" cites a retail bank where AI agents transformed the creation of credit risk memos. Credit turnaround time there fell by 30 percent, while productivity gains ranged from 20 to 60 percent. Before the agents, according to the guide, the memos took relationship managers weeks of manually reviewing ten different data sources. Anthropic presents the bank as an example of what organizations deploying agents are achieving.